Claude's web search tool, which gives the model real-time web content with citations, has a per-search price on the Claude API of $10 USD for every 1,000 searches. The unit of billing is the search itself. A query that returns a single page and a query that returns many pages each count as one use. Searches that fail with an error are not billed, so an attempt that ends in an error code such as `unavailable` or `query_too_long` adds no search fee. Standard token costs for search-generated content are charged on top of this fee.